**When a ported prompt leaves the result unstated**

An old prompt might say only "summarize this meeting" while its author has a definite picture in mind: decisions first, then action items with owners. If that prompt is headed for a current Claude model, such as a Claude 4.6 or later model or Claude Haiku 4.5, the picture belongs in the prompt text. Spell out precisely what you expect to see returned. In Claude prompt migration, this step is known as being specific about the behavior you want.